A lymphoma trial can be assessed on imaging with the Lugano criteria, while a solid tumor trial can use RECIST v1.1. Cognition can be measured with MMSE or MoCA, function with Karnofsky, ECOG or the Barthel Index, and quality of life with EQ-5D-5L, EORTC QLQ-C30 or SF-36. These pairings come from the list of example validated instruments in the clinical-trial-protocol skill in Anthropic's life-sciences GitHub repository, which says the choice should suit the trial's indication.